Whether Claude Tag setup shows the spend limit picker on **Launch Claude Tag** depends on how the organization pays. With invoicing, or with billing in a currency other than US dollars, the picker appears whatever the balance is. An organization that pays by card in US dollars and holds no credits is asked to load some. Selecting **Skip** lets setup continue, though Slack channels run nothing until the balance is funded. The screen that replaces the picker in this case is the **Buy usage credits** step.